**Worked Example: From a Kickoff Meeting to an Exported Brief**

Suppose a project lead has just left a kickoff meeting and wants to end up with a project brief in PDF form. The lead uses Google Docs Skills - Automations.app, a Claude marketplace plugin made by Automations.app. It holds 12 Google Docs skills covering meeting notes, briefs, accessibility, client reports, SOPs, templates, tabs, review, sharing and read-only Docs API planning. Three of the skills, as the plugin's listing describes them, line up with this job.

**Step 1: sort the meeting notes.** The notes from the kickoff sit in a Google Docs document. The lead turns to `google-docs-meeting-decisions`, whose purpose is to pull decisions, proposals and follow-up actions out of Google Docs meeting notes.

**Step 2: draft the brief.** The lead also has rough notes on the project itself. For these, the relevant skill is `google-docs-brief-builder`, which shapes rough notes into a project brief in Google Docs. The listing names four things that the brief includes: testable outcomes, boundaries, owners and open decisions.

**Step 3: check the document before export.** With a draft in place, the lead uses `google-docs-accessibility-and-export`. That skill reviews a Google Docs document for readable structure and for accessibility, and it checks for usable export to PDF or DOCX. PDF is the format that matters in this case.

The order of steps here is one illustration. The listing describes each of the three skills separately, by its own task.